**Q: My Claude Code mod counts subagents in an `agent.spawn` hook, and the total is higher than the number Claude actually created. Why?**

Resumed runs are probably being counted. On Claude Code v2.1.299 or later, `agent.spawn` also fires when a subagent that finished or stopped is about to run again, for example when Claude sends it a message with the `SendMessage` tool. On such an event, `e.resume` is `{ agentId }`. Skip those events inside your hook so that a resumed subagent isn't counted again:

```js
if (!e.resume) count++
return next(e)
```

Before v2.1.299, the hook didn't run on resume, which is why older counting code can overcount after an upgrade.